**Session has no repo and no error with `ant beta:worker poll`**

*My local `ant beta:worker poll` worker runs sessions on our self-hosted Claude Managed Agents server, but the repository I attached isn't there. Nothing errored. I was about to promote this worker to production, too.*

The missing repository is expected. This local worker doesn't clone a session's repositories, so the session runs without them and your client gets no error.

Hold off on the promotion, because this setup is meant for local experiments only. The worker holds the environment key, which the server accepts for every session in the environment, and it runs every session's tools in one process. For anything beyond an experiment, start one container per session and run `ant beta:worker run` in it.